**Q: Our analysts spend ages checking IOCs against one intel feed after another. Is there a Claude example that automates the legwork and outputs something our security tooling can take in?**

The Claude Cookbook recipe "Threat intelligence enrichment agent" (April 2026, by Jannet Park) targets that job. It builds an agent that autonomously investigates IOCs, or indicators of compromise.

The agent queries multiple threat intel sources, cross-references the findings, and maps them to MITRE ATT&CK. It then produces structured reports for integration with SIEM (security information and event management) and SOAR (security orchestration, automation and response) systems. Look for it under the Cookbook's Tools, Agent Patterns, and Cybersecurity categories.